# How to re-authorize a claude.ai connector while using Claude Code Remote Control

Remote Control lets you drive a Claude Code session running on your own machine from claude.ai/code or the Claude mobile app. It is available on Pro, Max, Ultra, Team, and Enterprise plans. If a claude.ai connector in that session needs authentication, the mobile app and the web can't show you the `/mcp` panel. You generate the authorization link on the machine that runs the session and then open it on whichever device you are holding.

**1. Find the connector's name.** Names of claude.ai connectors begin with `claude.ai`. The Slack connector is called `claude.ai Slack`.

**2. Request the link.** Open a terminal on the session's machine, for example over SSH, and pass the name in quotes:

```bash
claude mcp login "claude.ai Slack" --no-browser
```

The command prints a claude.ai link and then exits. The `--no-browser` flag stops it from launching a browser on that machine, which may not be the device in front of you.

**3. Authorize.** Open the printed link in your browser and complete the authorization on claude.ai.

**4. Put the connector to use.** A session that you start after authorizing picks up the connector with no extra step. A session that was already running has to reconnect. Use the same name, this time without quotes:

```text
/mcp reconnect claude.ai Slack
```

You can enter this at the Claude Code prompt, or send it from the mobile app or the web, provided the session runs in an interactive terminal. In the terminal, Claude Code reports that it reconnected to `claude.ai Slack`. On mobile or web, the reply reads `Reconnected "claude.ai Slack".`